Sharing with specific people is the default way to share a Claude chat on claude.ai. The person who owns the chat invites others by entering their email addresses, and the chat stays private to those chosen people. Each of them can view a snapshot of the conversation, meaning a copy of the chat as it stood when it was shared. This method differs from a public link, which lets anyone who has the link view the chat. Public links aren't available on Team and Enterprise plans.